**Something unexpected in the Verification Portal?**

If Anthropic's Verification Portal suggests connecting your organization to a different one, hold off, because undoing a link isn't something you can do alone. Hold off too when the terms you came for aren't displayed. A third reason arises before you even open the portal: earlier acceptance of zero data retention (ZDR) terms, or offerings that are all non-promptable, may mean you don't need to accept. Each case calls for asking your Anthropic account team before proceeding with the **Platform Zero Data Retention terms**.